One dollar per million input tokens and five dollars per million output tokens is the Claude API price of Claude Haiku 4.5. Prompt caching on this model adds three more rates. A million tokens read from the cache cost $0.10, which is the standard 0.1x of base input. A million tokens stored in the 5-minute cache cost $1.25, and the same amount stored in the 1-hour cache costs $2.